`transparency_log_consistency_proof` is the fixed value of the `type` field in the response from `GET /v1/compliance/transparency_log/consistency`, a Compliance API endpoint of the Access Transparency transparency log. Two more fields accompany it. `hashes` is an array of strings holding the base64 proof hashes in RFC 9162 order. `checkpoint` is a string holding the latest signed checkpoint, which is what the proof extends to and which carries the tree size. The log is in beta, so response shapes can change.